**Tool Reference: The MongoDB Atlas Plugin for Claude, Grouped by Target**

The Claude marketplace listing for the MongoDB Atlas plugin gives its tools in alphabetical order. Regrouping a selection of them by what their names refer to makes them easier to compare.

| Target | Tools |
|---|---|
| Collections and aggregation | `aggregate`, `aggregate-db`, `collection-indexes`, `collection-schema` |
| Clusters | `atlas-create-cluster`, `atlas-create-free-cluster`, `atlas-inspect-cluster`, `atlas-list-clusters`, `atlas-pause-resume-cluster`, `atlas-upgrade-cluster` |
| Organizations and projects | `atlas-list-orgs`, `atlas-list-projects`, `atlas-create-project` |
| Database users | `atlas-create-db-user`, `atlas-list-db-users` |
| Access lists | `atlas-create-access-list`, `atlas-inspect-access-list` |
| Stream processing | `atlas-streams-build`, `atlas-streams-discover`, `atlas-streams-manage`, `atlas-streams-teardown` |
| Alerts and sample data | `atlas-list-alerts`, `atlas-load-sample-dataset` |

The four tools in the first row differ from the rest in having no `atlas-` prefix. Clusters form the largest group in the table with six tools, and two of those six create a cluster, one of them a free cluster.

Among the organization and project tools, projects have both a list tool and a create tool, while organizations appear only in `atlas-list-orgs`. Database users pair a create tool with a list tool, and access lists pair a create tool with an inspect tool.

The stream tools share the `atlas-streams-` prefix and end in build, discover, manage and teardown. They correspond to the plugin's feature for building streaming pipelines, in which a user creates, monitors and manages the workspaces, connections and processors of Atlas Stream Processing.